**Keeping plugin eval costs predictable**

Every eval run and every judge-scored grader in a Claude Code plugin eval is a model call on your account. For suites that run on each change, choose only graders (pass/fail checks) that need no judge model. When you chart `claude plugin eval` scores over time, exclude runs with `skippedPaidGraders` and any document showing `partial: true`. Where the comparison against no plugin isn't needed, skip the baseline by passing `--ablation none`. The command requires Claude Code v2.1.269 or later.